Only ordinary text turns reach the screen when Anthropic's Python Streamlit support example redraws its conversation with Claude. The opening task instructions and their acknowledgment are skipped by position, and tool use blocks are skipped because their content is not a string. Position is handled by `st.session_state.messages[2:]`, type by `isinstance(message["content"], str)`, and display by `st.markdown` inside `st.chat_message`:

```python
for message in st.session_state.messages[2:]:
    if isinstance(message["content"], str):
        with st.chat_message(message["role"]):
            st.markdown(message["content"])
```